Why did Anthropic view or keep this content? Every answer on a Claude Platform Access Transparency event comes from a fixed list. Viewing is explained by an incident affecting your organization (`incident_response`) or by a usage-policy or safety investigation (`safety_review`). Preservation is explained by evidence for a child safety report (`csae_report`) or by a Trust and Safety policy-violation investigation (`policy_violation_investigation`). The list is closed, and Anthropic has committed to updating the Access Transparency page should it add an entry. The field holding the value is `reason_code`.